Content that recurs across Claude API requests, such as conversation history, tool definitions, large context documents, and system instructions and prompts, should be cached to get more throughput from existing rate limits. Tokens read from cache don't count toward the default input tokens per minute limit. The number to watch while adjusting prompt caching is the cache hit rate, which the Claude Console shows on its Usage page (platform.claude.com/spending/api-usage).